**Can't everyone just grab Claude Desktop from claude.com/download?**

*I manage our Windows laptops and we're rolling out Claude Desktop with third-party inference. I assumed the website download is the package I'd deploy anyway.*

It isn't. The Windows download on claude.com/download is Claude Setup (`Claude Setup.exe`), an interactive installer meant for a single device. For Claude Desktop on third-party (3P) on Windows devices that you manage, deploy the `.msix` package or the offline installer, and tell users not to run Claude Setup. If no administrator approves it, Claude Setup can offer the legacy `.exe` install. That install lacks the virtual machine that Claude Desktop runs on the device for tasks, where Claude works with files and tools, so it limits what Claude can do in them.